Planning Center's listing in the Claude marketplace includes a set of form tools and a set of note tools. The four form tools are `people_forms`, `people_form_fields`, `people_form_submissions` and `people_form_submissions_create`. The three note tools are `people_notes`, `people_note_categories` and `people_notes_create`. All seven share the `people_` prefix, and each set has one tool whose name ends in `_create`.